A computer science student hears that pressing the space bar once can turn on the microphone in Claude Code. He hesitates, because he still types about half of his messages and pictures a recording starting between every two words.

Tap mode, the Claude Code CLI voice dictation mode enabled with `/voice tap`, avoids that conflict. The first tap of `Space` starts recording when the prompt input is empty. Once he has typed something, spaces go into the message normally, so he can compose by keyboard as usual. To speak a fresh prompt, he begins from an empty input, taps `Space`, talks, and taps again to stop.

One case differs: after a recording stops by itself, tapping `Space` with the cursor at the end of the unedited words resumes it. Dictation requires a Claude.ai account and a local microphone.